Suppose a mobile team lead has two identity profiles bound for @Claude, the agent that answers when tagged in a connected chat surface. One profile covers the iOS app's GitHub repository and the other covers the backend's. He worries that the second profile will cancel the first and leave sessions able to see only the backend.

It won't. According to the config-guide skill of the claude-tag-troubleshoot plugin (in Anthropic's claude-tag-plugins repository), the setting involved is repository permissions on an identity profile. It grants a session the ability to read, and optionally write, specific repos. These permissions are additive: the session receives the union of the permissions from every bound identity profile. With both profiles bound, the lead's sessions can reach the iOS repo and the backend repo, so he has no need to copy one profile's repos into the other.